**How do I keep files from one code execution request around for the next?**

Reuse the container. On the Claude API, pass the container ID from an earlier response in the top-level `container` parameter, and the files Claude created remain available. In the Python SDK, where `response1` is that earlier response:

```python
response2 = client.messages.create(
    container=response1.container.id,
    model="claude-opus-5-6",
    max_tokens=4096,
    messages=[{"role": "user", "content": "Read /tmp/number.txt"}],
    tools=[{"type": "code_execution_20250825", "name": "code_execution"}],
)
```

This keeps files. For the Python interpreter state to persist as well, you need tool version `code_execution_20260120` or later together with programmatic tool calling. Claude Haiku 4.5 is an exception: programmatic tool calling and REPL state persistence aren't available on it, so the newer versions act like `code_execution_20250825`.